# Who does what on Claude Platform on AWS

Claude Platform on AWS makes the full Anthropic platform reachable through an AWS account. That includes the Messages API, Agent Skills, code execution and beta features. Two companies are involved, and their responsibilities are divided as follows.

Anthropic operates the service. AWS contributes three things: the authentication layer, access control based on IAM (AWS Identity and Access Management), and billing integration through AWS Marketplace.

Data processing follows the same division. For inference inputs and outputs, the data processor is Anthropic. AWS handles billing and identity metadata under the marketplace model. Customers who use Claude this way are subject to Anthropic's data use terms.

Operating the service and supplying the infrastructure are separate matters. Anthropic uses AWS infrastructure to process API requests, to run model inference, and to store workspace content such as prompts, outputs, files, Skills and batches. Older workspaces carry an exception: if a workspace was created before September 18, 2026, 00:00 UTC, Anthropic might process its requests, store its data and run its inference outside AWS. Subservices might change without notice for older and newer workspaces alike.

Amazon Bedrock is the contrasting arrangement. Both offerings deliver Claude through AWS, but on Bedrock it is AWS that operates the stack, acts as inference data processor and manages rate limits and quotas. This holds for both Bedrock endpoints, `bedrock-mantle` and `bedrock-runtime`. On Claude Platform on AWS, all three of those roles belong to Anthropic.